# Troubleshooting: the `mcp-proxy` log shows `401` or nothing after a test

**Setup:** a Claude Enterprise MCP tunnel deployed to Kubernetes in the `mcp-tunnel` namespace, with a custom connector already added in claude.ai. `mcp-proxy` is the tunnel stack's proxy, and its log records what your MCP server answered.

**Symptom:** this command prints only `401` lines, or nothing for your connector.

```bash
kubectl -n mcp-tunnel logs -l app.kubernetes.io/component=gateway \
  -c mcp-proxy --prefix --tail=-1 --since=2m | grep "request completed"
```

**1. Was the whole test done?** A member of the organization has to find the connector in their claude.ai connector settings, click **Connect** to sign in, and then ask Claude to use one of its tools. A `status` of `401` logged before sign-in is normal and needs no fix.

**2. Did you run the command in time?** It must run within 2 minutes of the call, which matches `--since=2m`. If more time passed, have the member call the tool again.

**3. Are you reading the right line?** Match the connector's hostname in `request_host`, then read `status` on that line.

**4. Does the tunnel run in more than one place?** With several clusters or hosts, read the log on each and repeat the call until every one shows a new line. The exception is a procedure that names the install to test. For another install of an existing tunnel, keep testing until that install's own log shows `request completed` with `200` or `202`.

**Reading the outcome:** `200` or `202` at the time of the request means that the tunnel works. If the call still has no line, or has another status, find where the request failed. Healthy pods do not settle the matter, because only the tool call proves that the domain and the certificate are correct.